A law student preparing a seminar asks what happens to a company that benefits from a contributor's patent grant and then sues over the same software. Section 3 of the Individual Contributor License Agreement (CLA) v2.2 for Anthropic's Claude for Financial Advisors project addresses it. The trigger is any entity instituting patent litigation against the Contributor or any other entity, including a cross-claim or counterclaim in a lawsuit, alleging that the Contribution, or the Work contributed to, constitutes direct or contributory patent infringement. The "Work" is the agreement's term for products Anthropic owns or manages. When that happens, any patent licenses granted to the litigating entity under the agreement for that Contribution or Work terminate as of the date the litigation is filed. The filing date, rather than a later judgment, is when the licenses end.